**Spotting a paused tool call in a Claude Managed Agents stream (Ruby)**

A tool call in a Managed Agents session can stop and wait for the developer's verdict. This happens when the permission policy is `always_ask`, and also under `auto` if no determination was made about the call. A Ruby program using the beta sessions API detects the pause on the tool-call event itself, typed `:"agent.tool_use"` or `:"agent.mcp_tool_use"`, by testing `event.evaluated_permission == :ask`. The same event names the tool in `event.name`.

```ruby
# stream comes from client.beta.sessions.events.stream_events(session.id)
stream.each do |event|
  next unless [:"agent.tool_use", :"agent.mcp_tool_use"].include?(event.type)
  puts "#{event.name} is waiting" if event.evaluated_permission == :ask
end
```